A hospital network's operations director keeps hearing that her analysts lose most of their week to repetitive work, and she wants to know whether any vendor builds for organizations like hers. One candidate is Athena Intelligence, a startup led by founder and CEO Brendon Geils. Its product has two parts: an AI-native workspace and an autonomous agent. Paired together, they handle the repetitive, time-intensive parts of knowledge work. Healthcare systems are among the customers Athena serves, alongside Fortune 500 enterprises, law firms, financial services organizations and government agencies. Anthropic's case study on the company says Claude powers the vast majority of autonomous work on the platform.